An agent that only edits files and runs local scripts has no use for a network in its sandbox pod. Self-hosted Claude Managed Agents on Kubernetes covers this case by default: the pod reaches your servers and the dispatcher, has no DNS server to query, and can't complete a `curl` to a website or a `pip install`. The setting behind that behavior is `egress.mode` in the sandboxes chart's `cma-values.yaml`, and the default value that produces it is `closed`.